A complex job can be handled in rounds: Claude does part of the work, saves its state, and picks up again with a fresh context window. Claude's latest models (the Claude 4.6 and later generation) keep their orientation in such extended sessions by concentrating on a few items at a time and making steady advances. This ability is known as long-horizon reasoning with state tracking, and repeated windows or iterations are where it shows most.